Someone looking for a compact starting point for a reasoning, tool-using agent on the Claude API can study Anthropic's inventory agent. The project is small, and it shows an agent doing its reasoning in between calls to tools and holding on to that reasoning as the conversation moves to its next turn. It appears in the example called "Build an agent that thinks across tool calls". An agent like this must store the thinking blocks from Claude's responses and send them back during a tool loop.